A project schedule for a ferry-timetable assistant lists "turn on safeguards" for this week and "decide where the data goes and which key to use" for next month. The assistant runs on Claude Platform on AWS, and its developer asks whether the two tasks can really be that far apart.

They belong together. On Claude Platform on AWS, setting up Enterprise Frontier Safeguards (EFS, in beta) means turning it on for a workspace and choosing that workspace's storage and key as part of the same setup. Claude Models on Google Cloud (Anthropic managed) works the same way.

The storage here is customer-owned: a bucket in the customer's own cloud account, encrypted by a key that the customer creates. The developer should move the storage and key decision forward so that it is settled when EFS is turned on.